Claude for Microsoft 365 lets a user bring an additional document into the conversation. In Anthropic's product, which runs Claude inside Excel, PowerPoint, Word, and Outlook, the user drops a PDF or doc into any sidebar. Claude then reads it alongside the file that is open and references it in the other apps.